Chapter 6 of Anthropic's financial services guide to building autonomous AI agents is titled "Building your implementation roadmap, timelines, and team." It sets out a structured approach for deploying Claude-powered agents on AWS inside financial institutions. The roadmap has three phases: prove value with a pilot, expand strategically, and scale across the enterprise. According to the chapter, putting autonomous agents to work in financial services calls for careful planning that covers regulatory requirements, risk management and operational resilience.